**Q: What goes inside the square brackets after an event name like PreToolUse in a Claude Code hook config?**

A: In the examples of the plugin-dev hook-development skill, each hook event holds an array of entries. An entry has two parts: a `matcher` and a `hooks` array. Matcher values in those examples include "Write", "Write|Edit", "Edit" and "*". The `hooks` array contains the hook objects, each marked `"type": "command"` for a bash command or `"type": "prompt"` for an LLM evaluation.

```json
{
  "PreToolUse": [
    {
      "matcher": "Write",
      "hooks": [
        {
          "type": "command",
          "command": "${CLAUDE_PLUGIN_ROOT}/hooks/validate.sh"
        }
      ]
    }
  ]
}
```

In a plugin's `hooks/hooks.json`, the skill says to wrap this whole structure in `{"hooks": {...}}`.